**Q: Why can't anyone just sign up and use the Claude Mythos models?**

Anthropic restricts them because of what they can do. It describes Claude Mythos Preview and Claude Mythos 5 as models with significantly stronger cybersecurity capabilities, especially in exploit reasoning. In Anthropic's view, this capability carries the greatest potential for misuse in security. For that reason, the company said on its cybersecurity solutions page that it was limiting initial access to a small number of partners through Project Glasswing. Anthropic frames Project Glasswing as its approach to dual use with Claude Mythos models, meaning capability that can serve defenders and attackers alike. The limit is described as applying to initial access.